# How Claude Desktop Reaches Box on Third-Party Inference

An organization that deploys Claude Desktop on third-party inference can let Claude work with its Box content. The link is Box's remote MCP server, a Model Context Protocol endpoint at `https://mcp.box.com`. Two pieces make the connection possible: an OAuth client that a Box admin creates, and a client secret helper script installed on each device.

## Where the data goes

Traffic flows directly between the user's device and Box. Anthropic's infrastructure carries neither Box data nor Box tokens. Content that Claude reads from Box still leaves the device by another route, though: it joins the conversation, and the conversation is sent to the organization's inference provider.

Since each device makes its own connection, it needs outbound HTTPS access to three hosts:

- `mcp.box.com`
- `account.box.com`
- `api.box.com`

## Why a helper script is involved

Box's MCP server accepts only an OAuth client created by a Box admin, and Box's token endpoint asks for that client's secret. The Enterprise Admin Console, where admins add managed MCP servers for Claude Desktop, stores client secrets for one kind of client only: Google Desktop-app clients. A Box client is not one of those, so the console cannot hold its secret. Each device fills the gap by supplying the secret through the helper script, and the console entry for Box records the path to that script in place of the secret itself.